Keeping a million prompt tokens cached for an hour costs $2 on Claude Haiku 4.5, $4 on Sonnet 5.6, 5.5 and 5, and $6 on Sonnet 4.6. It rises to $8 on Opus 5.6 and 5.5 and $10 on Opus 5, 4.8, 4.7, 4.6 and 4.5. Fable 5.2 and Mythos 5.2 charge $16, while Fable 5.1, Mythos 5.1, Fable 5 and Mythos 5 charge $20; those three Mythos versions are in limited availability. This Claude API prompt caching rate is the 1-hour cache write price.